**Code review: a PHP handler for Managed Agents custom tools**

A pull request adds handling for `agent.custom_tool_use`, the event through which a Claude Managed Agents session (beta API) asks the application to run one of its own tools. Here `runTests()` is the application's function and returns a string.

```php
if ($event->type === 'agent.custom_tool_use') {
    $output = runTests();
    $client->beta->sessions->events->send(
        $session->id,
        events: [
            [
                'type' => 'user.custom_tool_result',
                'customToolUseID' => $event->id,
                'content' => [['type' => 'text', 'text' => $output]],
            ],
        ],
    );
}
```

**Approved: the result payload.** The output goes back as a `user.custom_tool_result` event. Its `customToolUseID` is the ID of the `agent.custom_tool_use` event being answered, and `content` holds a text block, which might read "All 42 tests passed."

**Blocking: no permission check.** `runTests()` executes for every call. The handler has to look at the event's `evaluated_permission` first. When the value is `ask`, the call must be confirmed before the tool runs. When it is `deny`, the handler must neither run the tool nor send an answer.

**Blocking: double handling after a reconnect.** The service lists past events and then tails the stream when it reconnects, and an event can show up in both. It needs a seen set: assign `$seenEventIds[$event->id] = true` for each item of `$client->beta->sessions->events->list($session->id)->pagingEachItem()`, then in `foreach ($stream as $event)` use `continue` if `isset($seenEventIds[$event->id])`, and otherwise mark the ID before handling.

**Follow-up: paused calls from before the reconnect.** Skipping seen IDs must not leave an old `ask` hanging. One found in the history with no confirmation and no result still needs an answer. For `agent.tool_use` and `agent.mcp_tool_use` events, that is `ManagedAgentsUserToolConfirmationEventParams::with(result: 'allow', toolUseID: $event->id)`, or the same with `'deny'`.